# Design note: who owns each step when Claude automates a workflow

**Decision.** For every workflow in an organization-wide Claude rollout, each step is assigned to one of three parties: admins, champions, or Claude running on its own.

**How the boundary moves.** The assignment is revised on evidence. Claude's share widens where a workflow's output proves reliable. Where errors appear, a person takes the step back.

**Who does what.** Champions are enthusiastic adopters who help their peers adopt Claude. They participate in the pilot if one is run, test workflows, give demos at workshops, maintain plugins (packages of skills and connectors) and drive adoption within their departments. They and other power users build workflows for their own teams. Admins and rollout leaders do not build every workflow; their work is strategy, choosing champions and enablement.

**What does not move.** Accountability stays with people at the organization, however much of the work is automated. When a champion publishes a skill, meaning a set of task instructions for Claude, someone at the organization owns that output and can explain it, defend it and fix it.

**Application to scheduled tasks.** A scheduled task is a saved prompt that Claude runs on an hourly, daily, weekly, weekday or on-demand schedule. Suppose that one posts a weekly digest to a shared channel. It can draw on connected tools, skills and installed plugins, like any regular task, and the digest it posts still has a human owner. That owner should know one limit: the task reaches files on the user's computer only while the Claude desktop app is open. If errors appear in the digest, a person takes over the faulty step.